# Where the Content of an Agent Skill Comes From

An Agent Skill is a set of instructions, written in a `SKILL.md` file, that an AI agent loads when the skill activates. Its value depends heavily on where those instructions came from.

A frequent mistake is to ask an LLM to write the skill from nothing but its general training knowledge. Without domain-specific context, the model produces vague, generic procedures: lines such as "handle errors appropriately" or "follow best practices for authentication." What is missing are the specific API patterns, edge cases and project conventions that make a skill worth having.

Skills that work are grounded in real expertise, so domain-specific context has to be fed into the creation process. There are two ways to supply it.

The first is extraction from a hands-on task. The author completes a real piece of work in conversation with an agent, supplying context, corrections and preferences as the work proceeds, and afterwards pulls the reusable pattern out into a skill.

The second is synthesis from existing project artifacts. Here the author gives an LLM a body of knowledge that already exists and asks it to synthesize a skill. The material has to be specific to the project. A data-pipeline skill built from a team's own incident reports and runbooks will outperform one built from a generic "data engineering best practices" article, because the team's documents contain its schemas, its failure modes and its recovery procedures.

An LLM can take part in creating the skill either way. The pitfall is not using a model but leaving it without the domain knowledge.